A property manager is about to upload his rent ledger so Claude can build a summary spreadsheet. He plans to start the job, leave for a site visit, and collect the result later, and he asks whether there is any reason to stay at his desk.

Anthropic gives one. Its announcement of Claude's file creation feature, dated September 9, 2025, carries this warning: "This feature gives Claude internet access to create and analyze files, which may put your data at risk. Monitor chats closely when using this feature." The risk comes from the internet access that Claude has while creating and analyzing files. Anthropic's instruction is to watch the chat closely, so the property manager should run the task when he can follow the conversation rather than leaving it unattended.